Before touching the instructions of her Claude agent, a developer at a real-estate listings site copies the old prompt into a spreadsheet, afraid that an edit will overwrite it. Claude Managed Agents already keeps that history. An agent object is immutable per version, and an update that changes the agent creates a new version. The earlier version stays as it was.

In the PHP SDK the effect is visible in the returned object, where `$agent` is the existing agent:

```php
$updatedAgent = $client->beta->agents->update(
    $agent->id,
    version: $agent->version,
    system: 'You write concise, factual property descriptions.',
);
echo "New version: {$updatedAgent->version}\n";
```

A session can name a version along with the agent ID, as in `agent: ['type' => 'agent', 'id' => $agent->id, 'version' => $agent->version]` on `$client->beta->sessions->create()`. She can review the history with `$client->beta->agents->versions->list($agent->id)`.